**A role session name may be the caller's own choice**

While reviewing a Safety Case on Claude Platform on AWS, you may see a role session's ARN as the sender's identifier for a flagged message. The caller might have picked the session name in that ARN, which the Safety Cases API (beta) returns in `subject`. The IAM principal's ARN, signed by AWS, comes separately in `provider.signed_principal`. Both values describe the AWS caller and live in the message's `actor`, whose type on this platform is `federated_actor`.